**Can I just batch all my history fixes into one PR and see if Opus 5.5 stops dropping thinking?**

If your project has an eval, run the work as a hill-climb, with one change per round. Opus 5.5 has preserved thinking, the Claude API check that invalidates replayed `thinking` blocks when content sent earlier has been rewritten. The metric for the loop is the drop count.

Each round goes like this: make a single change, measure it, then keep or revert it. Every fix gets its own measured result that way. The `hillclimb` subcommand of `/claude-api` provides the loop, and it drives the fixing stage of the `/claude-api preserved-thinking-migration` workflow. The precondition is the eval, which has to exist first.